`arcjet` is a skill included in the Arcjet plugin on the Claude marketplace. It adds Arcjet security protection to five kinds of code: HTTP routes, AI agent tool calls, MCP (Model Context Protocol) servers, background jobs and queue workers. According to the plugin's listing, the protections it covers include rate limiting, bot detection, email validation and prompt injection.